An independent game designer needs concept images, a short video, and some edits to pictures he already has. He doesn't know which generation model suits each job or how to word his requests.

In the Krea plugin for Claude, the skill that addresses both gaps is `krea-generate`. It supplies model recommendations and prompting guides. The first helps with choosing a model, and the second helps with writing the prompt.

Timing is part of its description, which says to use it "before any image, video, edit, or enhancement generation (beyond the simplest one-shot request)." So the designer's order of work is to consult `krea-generate` first and generate afterward. The exception is in the parentheses: the simplest one-shot request can go ahead without it. His set of images, video, and edits goes beyond that.